Four pieces make up an OAuth credential for an MCP server in Claude Managed Agents: the server's address, the access token, an expiry time and the refresh settings. In Go these are `MCPServerURL`, `AccessToken`, `ExpiresAt` (built with `anthropic.Time`) and `Refresh` on `anthropic.BetaManagedAgentsMCPOAuthCreateParams`. The credential is saved into a vault, the object that keeps MCP credentials, with the vault's ID as the argument after `ctx`. Below, `refresh` is an `anthropic.BetaManagedAgentsMCPOAuthRefreshParams` value and `expiry` is a `time.Time`.

```go
auth := anthropic.BetaVaultCredentialNewParamsAuthUnion{
    OfMCPOAuth: &anthropic.BetaManagedAgentsMCPOAuthCreateParams{
        MCPServerURL: "https://mcp.slack.com/mcp",
        AccessToken:  "xoxp-...",
        ExpiresAt:    anthropic.Time(expiry),
        Refresh:      refresh,
    },
}
credential, err := client.Beta.Vaults.Credentials.New(ctx, vault.ID, anthropic.BetaVaultCredentialNewParams{
    DisplayName: anthropic.String("Alice's Slack"),
    Auth:        auth,
})
```

The method doing the saving is `client.Beta.Vaults.Credentials.New`.